A federation rule in the Claude API may cover workspaces through `applies_to_all_workspaces` or through a legacy single `workspace_id`, and both of those fields live on the rule, which is where they have to be checked. They are not reflected in the response of the beta List Federation Rule Workspaces endpoint, which returns only enablements made explicitly for individual workspaces. For such rules, the output of `GET /v1/organizations/federation_rules/{federation_rule_id}/workspaces` is therefore not a full picture of where the rule applies.